**Where a helper agent's edits end up**

Nadia runs a large migration as a Claude Code background session, and that session hands parts of the work to subagents, the helper agents a session can spawn. She wants to know whether they might touch her working copy, and how to keep one of them apart from the rest.

A subagent inherits the working directory of the background session that spawned it. Once the session has moved into its git worktree, the subagent's file edits land in that same worktree and not in Nadia's working copy.

To give a subagent a separate worktree of its own, she sets this in the subagent's frontmatter:

```yaml
isolation: worktree
```

Alternatively, `isolation: "worktree"` can be passed when the subagent is spawned.